A Compliance Access Key with the `read:compliance_user_data` scope authenticates requests for a remote (cloud) session's transcript in the Compliance API. Send it in the `x-api-key` header, with the session ID in the path:

```bash
curl --fail-with-body -sS \
  "https://api.anthropic.com/v1/compliance/apps/sessions/remote/cse_01WpQrStUvXyZaBcDeFgHjK6/messages" \
  -H "x-api-key: $ANTHROPIC_COMPLIANCE_ACCESS_KEY" \
  -H "anthropic-version: 2026-10-21"
```

Only Claude Enterprise organizations can use this endpoint, and coverage of some products is in beta. An Admin API key is not a substitute: a call authenticated with one returns 403 Forbidden.